**Q: I'm building the discovery half of the search + execute pattern for a big MCP server. Plain keyword matching is acceptable for a first version, isn't it?**

It is. In the `build-mcp-server` skill (mcp-server-dev plugin), search + execute replaces one tool per endpoint with two tools over an action catalog. The skill says the ranking function `rankActions` can begin as simple keyword matching and be upgraded to embeddings if precision matters. The discovery tool, `search_actions`, is read-only, takes a plain-English `intent`, and returns the top 10 matches with their IDs, descriptions and parameter schemas. Its description tells the model to call it first.

```typescript
server.registerTool(
  "search_actions",
  {
    description: "Find available actions matching an intent. Call this first to discover what's possible. Returns action IDs, descriptions, and parameter schemas.",
    inputSchema: { intent: z.string().describe("What you want to do, in plain English") },
    annotations: { readOnlyHint: true },
  },
  async ({ intent }) => {
    const matches = rankActions(CATALOG, intent).slice(0, 10);
    return { content: [{ type: "text", text: JSON.stringify(matches, null, 2) }] };
  },
);
```